An online auction site pays premium prices to run its bidding-help agent in the quicker mode. Following a move to a newer model, the developer inspects the agent and finds it back at the ordinary setting.

In Claude Managed Agents (beta), fast mode is controlled by `speed` inside the agent's `model` object. An update to a new model replaces that object entirely, and `speed` becomes `"standard"` when it is left out. Keeping fast mode means sending `"fast"` in the update. In this Python SDK example, `agent` is the retrieved agent and `new_model_id` holds the ID of a model that supports fast mode:

```python
updated_agent = client.beta.agents.update(
    agent.id,
    version=agent.version,
    model={"id": new_model_id, "speed": "fast"},
)
```

Other settings worth keeping, such as `effort` or `inference_geo`, go in the same object. On a model without fast mode support, the API returns a 400 error and the agent stays as it is.